**Where the breakpoint actually ends up with computer use**

*If I attach `cache_control` to the computer use toolset in a Claude API request, what point in the prompt does it mark? Can I split the toolset partway through?*

It marks the point right after the toolset's definition. You set `cache_control: {"type": "ephemeral"}` on the computer use toolset entry, and the cached tool prefix runs through the end of that definition. Splitting it through a member's `configs` entry isn't possible: the marker isn't accepted there, as the members load as one definition.

Markers in the conversation work differently. Within a batch action, `cache_control` on a member `tool_use` or `tool_result` block is accepted and takes effect when that batch ends. Several markers act as one breakpoint, yet each counts toward the request's limit of four, so use at most one per turn.